While preparing next year's budget, a lab's finance coordinator hears that the science desktop app closed and that the tool is now inside Claude. He adds a placeholder line for a new subscription, just in case.

He can delete that line. Claude Science's move into Claude doesn't change pricing or billing: it is still included in the plan, and nothing separate has to be bought. How usage is counted depends on the plan:

- **Pro, Max, and Ultra:** usage counts toward the same limits as the rest of Claude, and usage credits work as they did before.
- **Team:** usage counts toward the same limits as the rest of Claude, and the organization's extra usage settings still apply.
- **Enterprise:** usage is billed as before, under the organization's existing usage and spend settings.